A team lead has a service with a large number of settings and asks which pairs could possibly affect each other. The configuration interaction audit in the Claude Security plugin for Claude Code builds an interaction map for this, and it links two options only where the code itself links them.

Five kinds of connection count:

- A predicate references both options.
- A normalization write lets one option's value rewrite another's.
- A read site of one option is reachable only under a value of the other.
- Both share an enforcement point (where a security check executes) or a protected resource.
- One logical setting is writable from multiple sources through precedence.

The number of possible combinations is exponential in the option count, but joint effects arise where code connects option values. Deriving candidates from the code makes the analysis linear in enforcement points and code connections.